**What the commerce-agents merchant agent will and will not remember**

Four kinds of material are kept out of merchant memory in the anthropics/commerce-agents reference merchant agent: content from listings, from reviews, from buyer messages and from metrics. Details about an identifiable customer are shut out as well. What gets in is the operator's own statements about how the business is run. Both the admission rule and the exclusions are written into the extraction prompt, which lives in `merchant_agent/memory.py` (a path under `merchant-agent/core/`).